User Profiles are a Claude Platform feature that supports creating, updating and deleting profiles. Once a profile exists, requests can be attributed to it from the Claude SDKs, and creation and attribution code is available for each SDK. The rules for user profiles are set out separately for each cloud platform, so a deployment follows the rules of the platform that it runs on.